**`anthropic-ratelimit-requests-reset` is a timestamp, not the wait**

`anthropic-ratelimit-requests-reset` on a Claude Compliance API 429 is an RFC 3339 timestamp marking when the window resets. It differs in form from `retry-after`, which is a count of seconds. Honor `retry-after`, because it might include a small safety margin beyond the reset time. In the response below, the reset lies 23 seconds after the `date` header, yet the instructed wait is 25 seconds.

```http
HTTP/1.1 429 Too Many Requests
date: Tue, 21 Apr 2026 14:38:02 GMT
retry-after: 25
anthropic-ratelimit-requests-reset: 2026-04-21T14:38:25Z
```